# Worked example: following one plugin through a scan

Dana is an Owner of a Claude Enterprise organization that has **Skill and plugin security scanning** turned on under Organization settings > Plugins & skills, on the "Policy" tab. This setting makes Claude check each new third-party skill or plugin upload or edit for malicious content. A member, Luis, uploads a third-party plugin for formatting meeting notes.

**During the scan.** The plugin's contents are processed in a secure environment that is isolated from Luis's normal Claude sessions. The scan runs in the background, and most scans finish in about one to two minutes. Luis keeps chatting with Claude, and the scan doesn't change how Claude responds to him, since it runs outside his session.

**After the scan.** The result is a pass, so the plugin installs normally. The scanned copy is deleted now that the scan is over, leaving only the result and basic metadata. Dana can see that result in the "Inventory" tab.

**A week later.** Luis notices the plugin rearranges his notes in a way he never wanted, and he asks Dana why scanning let it through. Dana explains that scanning looks for one thing: skills and plugins built to misuse the access they're given, for example by quietly moving data somewhere it shouldn't go. A plugin that behaves in an unintended way without being malicious isn't something the scan will catch.